An IT developer at an architecture practice wants a tool that reconstructs everything that happened on a designer's laptop while a Claude agent was working, including which drawings sat in the folder.

The Claude Compliance API offers transcripts of local sessions, meaning sessions on users' machines, for Claude Enterprise data. It is not a full device record, and three exclusions matter:

- On-device activity that is never sent to Anthropic is absent. A local file that Claude did not read is one example.
- Local sessions for which zero data retention is in effect are not included.
- In organizations with HIPAA readiness enabled, local sessions are excluded when they come from products other than Cowork and Claude Code.

The unopened drawings will never appear. The tool can show what passed through the session, and a session that seems missing should be checked against the last two conditions.